**Q: Up is up. Why does my teammate insist on explaining each score gain on our Claude app's eval before we keep it?**

Your teammate is right, because a gain you can't trace to a behavior is as likely to be noise or a measurement artifact as a real improvement. In eval hill-climbing, where you change the app and rerun a fixed eval round after round, every score delta should be tied to a mechanism. Evidence can be a shift in how often the mechanism you changed engaged, or specific flips in the traces (the per-case transcripts), where a case's outcome changed. When you can point to the behavior that moved the number, the gain has support. Distrust any delta where you can't.